An office manager at an architecture studio reports that the rooms' booking calendars look out of date, and that an old calendar connection is still hanging around. The developer who supports the studio needs to find the connections, refresh one and remove the other.

Zoom calls these connections calendar services, and the Zoom Rooms Calendar endpoints manage them. The Zoom plugin for Claude, in `anthropics/knowledge-work-plugins`, lists these in its Rooms reference:

```
GET    /rooms/calendar/services                    getCalendarServices
PUT    /rooms/calendar/services/{serviceId}/sync   syncACalendarService
DELETE /rooms/calendar/services/{serviceId}        deleteACalendarService
```

He lists the calendar services with `GET`. For the service that looks stale, he sends `PUT` to its `/sync` path, which starts the calendar service sync process. For the old one, he sends `DELETE` with its `{serviceId}`. Each path follows `https://api.zoom.us/v2`, and the required scopes appear on the Zoom API Hub page for each operation.